`anthropic.APIStatusError` closes a four-branch handler in the Claude API Python SDK (latest version required) by taking every error response that earlier branches left. Above it are branches for one error code, one HTTP status and a missing response (network failure or timeout). Any of them runs only after the SDK's own retries, if any, have failed.

```python
client = anthropic.Anthropic()

try:
    client.messages.create(
        model="claude-opus-5-6",
        max_tokens=1024,
        messages=[{"role": "user", "content": "Define entropy"}],
    )
except anthropic.EnforcedSpendLimitReachedError as e:
    print("Spend cap:", e.api_message)
except anthropic.RateLimitError as e:
    print("Other 429:", e.request_id)
except anthropic.APIConnectionError:
    print("No response")
except anthropic.APIStatusError as e:
    print(e.status_code, e.type)
```